**Q: Which scopes for Zoom's MCP tools that create a file and read a file's content?**

The MCP troubleshooting guide in the Zoom plugin for Claude, found in the anthropics/knowledge-work-plugins repository, names one required scope for each. The `create_file_with_content` tool requires `docs:write:import`. The `get_file_content` tool requires `docs:read:export`.

A scope is a permission carried by the access token, and the two tools use different ones. When `create_file_with_content` fails on scope, `docs:write:import` is the one to check. When `get_file_content` fails on scope, look for `docs:read:export`. A token used both to create files and to read their content needs both of these scopes.